# Timeline of a Dropped Socket in the Zoom Plugin's RTMS Bot

The example bot for Zoom RTMS (Real-Time Media Streams) in the Zoom plugin, from Anthropic's knowledge-work-plugins GitHub repository, runs on a signaling WebSocket and a media WebSocket. This timeline traces how its `ResilientRTMSConnection` class responds when the media socket fails during a meeting.

**First, an `error` event may fire.** The class logs the message and takes no further action. Errors alone never start a reconnect on either socket.

**Next, the socket emits `close`.** This event runs the disconnection handler. The identical handler listens on the signaling socket too, so a signaling loss would follow the same path.

**The counter rises and a delay is computed.** `reconnectionAttempt` goes up by one. Provided it remains within the configured maximum, the wait is calculated with exponential backoff, which the code comment illustrates as 2s, 4s, 8s and onward.

**After the wait, the bot reconnects.** It calls `connect()` again, and success returns the counter to 0.

```javascript
const delay = this.config.reconnect_base_delay_ms
              * Math.pow(2, this.reconnectionAttempt - 1);
await sleep(delay);
try {
    await this.connect();
    this.reconnectionAttempt = 0;  // Reset counter
} catch (error) {
    console.error('[RECONNECT] Failed:', error.message);
}
```

The length of the waiting stage can be changed with any of three variants that the example supplies. A capped version wraps the exponential value in `Math.min` with `30000`, so no pause exceeds 30 seconds. A linear version uses `config.reconnect_base_delay_ms * reconnectionAttempt`, growing by a fixed step instead of doubling. A jittered version adds `Math.random() * 1000`, a random 0–1000 ms, to the exponential delay in order to avoid a thundering herd of simultaneous reconnections.